**Denied tool calls in the Claude Agent SDK**

A denied tool call is one that Claude requested but that was not permitted to execute. In the Claude Agent SDK, the denial is reported to Claude as a rejection message. From there, Claude typically does one of two things: it attempts a different approach to the task, or it reports that it couldn't proceed.